A freelance developer has agreed to add live video classes to a yoga studio's website. He wants one sequence to keep in mind before he faces a long list of methods.

For the Zoom Video SDK for Web, a JavaScript library for custom browser video sessions, the video-sdk/web skill in the partner-built Zoom plugin (`anthropics/knowledge-work-plugins`) gives what it calls a universal formula: Create Client → Init → Join → Get Stream → Use. The skill says, "Once you understand this, you can implement any feature".

With `client` already created, the other four steps look like this, here with the optional WebRTC mode enabled:

```javascript
await client.init('en-US', 'Global', {
  patchJsMedia: true,
  webrtc: true  // Enable WebRTC mode
});
await client.join(topic, signature, userName, password);
const stream = client.getMediaStream();
await stream.startVideo();
```

The order matters: if `getMediaStream()` returns undefined, the skill's fix is to call it after `join()` completes. The full explanation is in `concepts/sdk-architecture-pattern.md`.